**Working out which sites a subagent can really reach**

*Claude Managed Agents, multiagent. Coordinator allows `example.com` and `arxiv.org`. A roster agent allows `arxiv.org` and `example.org`. Does the roster agent's list override?*

No list overrides another. A roster agent (one that the coordinator can call) is bound at once by its own lists, by those of every agent that called it, and by the coordinator's current lists. All `allowed_domains` lists on that path intersect, so your roster agent reaches only `arxiv.org`. Adding `example.org` gained it nothing, because the coordinator doesn't allow it.

The `blocked_domains` lists combine as a union: a host blocked by any agent on the path is blocked for the thread. A roster agent can therefore narrow `web_search` and `web_fetch` access but never widen it.